# Where do you run Claude Code? Choosing an install route for security-guidance

The security-guidance plugin, which makes Claude review and fix vulnerabilities in its own changes, is installed differently depending on where the session runs.

**In a terminal.** Launch `claude`, then enter the following at the prompt:

```text
/plugin install security-guidance@claude-plugins-official
```

This pulls from the official Anthropic marketplace. Select **Install for you (user scope)** so that new local sessions on the machine load it, and look for `Plugin is now active.`

**In the VS Code extension.** Open the **Manage plugins** dialog and install from there.

**In the Claude desktop app, working locally.** Follow the **Desktop app** tab of the plugin installation instructions.

**In the Claude desktop app, over SSH.** Put the plugin on the remote machine and begin a fresh session once it is installed. Relying on the copy on your own computer can fail: the reviews are implemented as hooks, and Desktop does not always send a plugin's hooks to the remote side. The prerequisites, such as Python on the `PATH`, have to be met on the remote machine, and the log that shows whether reviews ran is kept there too.

**In a cloud session.** Plugins from your user settings are not loaded, so the user-scope terminal install has no effect there. Plugins that an organization distributes through managed settings are covered by separate guidance, titled Manage plugins for your organization.

**Across a whole organization.** An administrator can turn the plugin on for everyone by setting `enabledPlugins` in managed settings.